**Checking navigation and setting file access for a browser agent**

An agent built on Claude's browser SDK toolset (beta, Python and TypeScript) can have your check run whenever Claude is about to `navigate` to a URL. You write that policy and hand it to the constructor as `url_policy` in Python or `urlPolicy` in TypeScript, and the SDK invokes it ahead of the navigation. File handling is configured separately. Upload roots and the exposure of download paths both belong to `file_policy`, which TypeScript names `filePolicy`.